`helm upgrade` is the first step in applying a settings change to self-hosted Claude Managed Agents on Kubernetes. From the top directory of the installed release's archive, run:

```bash
helm upgrade cma-server kubernetes/server/chart --namespace cma-server --wait
```

Add to that command every values file and every `--set` value that your servers use at present. Helm can drop whichever of them you omit, so passing only the value that you changed is not enough.